Owners of a modular synthesizer ask its companion assistant how to patch sounds, and each request opens with the same 200-page manual. Replies are slow, the bill is high, and the developer has started cutting chapters out of the manual by hand. She also plans to have old patch lookups cleared from long sessions.

Prompt caching addresses the repeated manual. It caches prompt prefixes, the opening portion of a prompt, which reduces both cost and latency. An unchanging manual at the start of every request is such a prefix.

Clearing old lookups is context editing, a beta feature used by sending `context_management` to `/v1/messages` with the beta header `context-management-2025-06-27`. The two features are connected: context editing interacts with the prompt cache. She should plan the clearing and the caching together and measure cost and latency with both turned on.